The region of an AWS KMS key for Claude customer-managed encryption keys (CMEK) is the customer's choice among the AWS commercial regions. Latency is lowest in `us-east-2`. In the AWS KMS console, the region is selected by switching to it before clicking **Create key**; with the AWS CLI, it is passed as the `--region` value of `aws kms create-key`.